Preserved-thinking migration applies only to a harness, meaning the code that assembles Claude API requests, that changes earlier turns, the `system` prompt or the `tools` list between requests of one conversation. Indirect changes count too. On models with preserved thinking, such as Claude Mythos 5.2, those are the parts recorded in each `thinking` block's `signature`. When the harness changes none of them, the work stops at once: there is nothing to migrate.